After each review run in Claude Code, Amara copies the findings out of her terminal and pastes them into the pull request on GitHub so that the author can read them. She would like to drop that manual step.

The `--post` flag of `claude ultrareview`, the command that runs ultrareview non-interactively, does it for her. When the target is a `github.com` pull request, `--post` publishes the finished findings to that PR:

```bash
claude ultrareview 1234 --post
```

The findings arrive as one plain comment, sent from Amara's own GitHub account, so they appear under her name. Nothing is posted unless she asks, because `--no-post` is the default. Both `--post` and `--no-post` require Claude Code v2.1.227 or later.